**Briefing: Why FutureHouse Selected Claude**

*Context.* FutureHouse, a research automation nonprofit, evaluated numerous AI models with its LAB-Bench benchmark before choosing Claude for its scientific agents. Anthropic's case study records three capabilities behind the choice, each of which FutureHouse regards as something scientific applications demand: recognizing uncertainty, contextual understanding and transparent reasoning.

*Recognizing uncertainty.* Skarlinski of FutureHouse said, "Claude is a very discerning model," and continued: "When evidence is insufficient, it will clearly indicate this rather than hallucinating an answer, which is crucial when explaining molecular mechanisms or gene interactions." This remark does not specify a model version; the one version named in the case study is Claude 3.7.

*Contextual understanding.* On this point Skarlinski was specific about the model: "Claude 3.7 is an excellent model for orchestration." The comment highlighted how the model processed complex scientific literature while keeping track of metadata such as citation counts and journal quality. In Skarlinski's words, this contextual reasoning "significantly improves our final outputs" compared to other approaches.

*Transparent reasoning.* A researcher on FutureHouse's platform can see why particular citations were chosen and what reasoning led to a conclusion. That visible trail supplies provenance, meaning a record of where a claim came from, which scientific work requires. Skarlinski summarized the design by saying, "Our agents function like next-generation search tools that not only process vast amounts of data but also explain their reasoning."